Last time a commodity manager asked four shops to price a bracket, each answered in its own layout and he could not line the numbers up. He wants to know what should go into the next request so that this doesn't happen again.

The `supplier-quote-request` skill in the Claude for Manufacturing plugin builds an RFQ (request for quote) package with these parts:

- the drawing and specification at the verified current revision
- the demand picture: history, open demand and forecast volume
- the quality clause list at its current revision
- commercial terms from the plant's standard
- a response schedule
- a mandated response format

The last item answers his problem. Because the package tells suppliers the format in which to bid, the skill says the returned bids are "comparable by construction", so the comparability comes from how the request was built.